**Q: Once the Anthropic Terraform provider's `anthropic_beta_skills` has returned my list, how can I tell where each skill came from?**

Look at each item's `source` attribute. It is a nested object, and the string you want is its `type`, which takes one of four values:

- `"custom"`: authored by the platform user and private to their workspace
- `"anthropic"`: published by Anthropic, shared and read-only
- `"anthropic_example"`: an Anthropic-published sample Skill
- `"plugin"`: resolved from an installed plugin

Because of the nesting, compare against `source.type`. This example collects the IDs of skills that were resolved from an installed plugin:

```hcl
data "anthropic_beta_skills" "all" {}

output "plugin_skill_ids" {
  value = [for s in data.anthropic_beta_skills.all.items : s.id if s.source.type == "plugin"]
}
```